Support tickets in a hardware vendor's help desk store only an opaque string such as `file_011CNha8iCJcU1wXNR6q4V8w` for each manual that was uploaded to Claude. Agents want to see a readable name and size beside the ticket. The developer's current workaround loops over every stored file until one matches.

A direct lookup exists. The Claude Files API, which keeps uploaded files for use in Messages API requests, returns a single file's metadata when given its file ID. In the Anthropic TypeScript SDK, the method is `client.files.retrieveMetadata`:

```typescript
const meta = await client.files.retrieveMetadata("file_011CNha8iCJcU1wXNR6q4V8w");
console.log(meta.filename, meta.size_bytes);
```

The result includes `meta.filename` and `meta.size_bytes`, the size in bytes, which fill the two fields on the ticket. The `client` is a `new Anthropic()` instance from SDK 0.119.0 or later, with no beta header.